An order that has passed its promised window without being fulfilled is time-sensitive and turns into a complaint, and nothing else in an owner's pulse report would bring it up. For those reasons, late Shopify orders are placed near the top of the report. The instruction comes from business-pulse, a skill in Anthropic's Small Business plugin, whose entry on fulfillment status reads "unfulfilled past SLA is the most actionable thing in the pulse," with SLA standing for service-level agreement.